**`transformations` and the `document` block**

The `transformations` field, which can turn image resizing into an error with `"oversized_image": "error"`, is not accepted on the `document` block of the Claude Messages API. PDF pages are rasterized to images server-side, at dimensions you do not control. There is one related place where the field does work: an image block nested inside a document's content accepts it just as any other image block does.